Batch work on the Claude API stays on your own bill, even when the customer behind it has linked their Claude organization to your OAuth app. Linked billing (beta) normally lets you pick the payer per request, but a message batch offers only one payer, your organization, charged in the usual way. There are two correct forms for a batched request: leave out the `billing_policy` field, or set `bill_to` to `self`. Neither form helps organizations that Anthropic limits to billing customers, since Message Batches are closed to them.